Cosign verification decides whether an MCP tunnel release for Claude Enterprise may be deployed. It covers three artifacts: the Helm chart, `tunnel-gateway`, and `tunnel-client`. If all three pass, deploy by the digests that you verified, and copy the release to your private registry if you use one. If fewer than three pass, don't deploy that release.